`usage` is the field in which each Claude API response reports what its request consumed. When prompt caching is in use, the input count is not a single number. It is split across `input_tokens`, `cache_read_input_tokens` and `cache_creation_input_tokens`. All three count toward the context window, which is the text the model can reference while it responds, so measuring the input's share of the window means adding them together.